Finding out whether a Claude API default changed recently, or on what date a new parameter, feature or model arrived, takes a record that carries dates. Claude Platform keeps one in its documentation on platform.claude.com. Fetch `https://platform.claude.com/docs/en/release-notes/overview.md` and scan the latest entries of the Release Notes page.